Production studio features in the Zoom Windows Meeting SDK are reached with `GetMeetingProductionStudioController()`, and meeting indicators with `GetMeetingIndicatorController()`. Documents map to `GetMeetingDocsController()` and immersive view to `GetMeetingImmersiveController()`. Real name auth uses `GetMeetingRealNameAuthController()`, meeting reminders use `GetMeetingReminderController()`, and raw archiving uses `GetMeetingRawArchivingController()`. What the Zoom plugin in Anthropic's knowledge-work-plugins repository calls Auto Accept Notification corresponds to `GetMeetingAANController()`. All eight pairings come from that plugin's architecture guide.